The appointment-booking server of a veterinary clinic chain runs on Kubernetes and reaches Claude Enterprise through an MCP tunnel installed with Helm. Last week an engineer pointed the running stack at the office's HTTP forward proxy and added that proxy under `networkPolicy.egress.mcpServers` in the chart's egress policy. The network team reports that pods may still bypass the proxy.

The egress policy is unfinished. A second change removes the pods' direct route to Anthropic, and it must wait until the tunnel client's `doctor` check shows that each pod uses the forward proxy. After the rollout ends and no old gateway pod remains, run this on every pod, substituting another install name for `mcp-tunnel` where needed:

```bash
kubectl -n mcp-tunnel exec <pod> -c tunnel-client -- \
  /tunnel-client doctor --config /etc/tunnel-client/config/tunnel-client-config.yaml
```

Both `relay.anthropic.com` hostnames need a `path` line naming the forward proxy and an `auth` line starting with `OK`. A client that still connects directly loses its connection when the route closes.